**Where the domain, language and raw data options are set**

The web domain, language and raw data options for the Zoom Meeting SDK for Windows all live in one structure. The domain, "https://zoom.us", goes in `strWebDomain` and the support address in `strSupportUrl`, both `const wchar_t*` strings. Language is an `SDK_LANGUAGE_ID` value such as `LANGUAGE_English`, held in `emLanguageID`. Raw data options sit in `rawdataOpts`, of type `RawDataOptions`, and config options in `obConfigOpts`, of type `ConfigurableOptions`. The Zoom plugin in Anthropic's knowledge-work-plugins repository documents this structure as `InitParam`, declared with `struct tagInitParam`.